**I'm brand new to this. If I build a web app that runs inside Zoom, what pieces does it have, and how do they fit together?**

The zoom-apps-sdk skill, part of the Zoom plugin in anthropics/knowledge-work-plugins, describes a Zoom App as three parts. The frontend runs in Zoom's embedded browser, inside the Zoom client. A backend handles OAuth and API calls. The Zoom Apps SDK (`@zoom/appssdk`) acts as the bridge. The skill treats this architecture as the foundation and says of its `concepts/architecture.md` document, "Without this, nothing else makes sense." It suggests reading that document first and then building the Express + SDK Hello World in `examples/quick-start.md`.